When one LLM plans subtasks and others execute them, the surrounding code must be able to read what the models return, and a response that strays from the expected format can break that step. The Claude Cookbook recipe "Orchestrator workers," dated December 19, 2024, addresses the need for dependable parsing by exchanging messages in XML, a benefit it labels structured coordination. It also warns that inexact formatting from a model may cause the XML parse to fail, and it offers JSON as another format worth weighing.